A presenter's attention is best spent on the story, yet generating slides, formatting them, arranging layouts and restructuring a deck are all chores that must get done. Those mechanical parts can be passed to Claude, which speeds up the job while control over the result remains with the person. This division of labor describes how the Claude for PowerPoint add-in is meant to be used.